**Sending Office add-in traffic through a gateway to Anthropic**

To have requests from Claude's Office add-ins go through your own LiteLLM proxy and then to the Anthropic API, map the name `claude-opus-4-7` to `anthropic/claude-opus-4-7`, turn on `drop_params`, and pull two secrets from the environment: `ANTHROPIC_API_KEY` and `LITELLM_MASTER_KEY`. Set the master key before launch, because LiteLLM authenticates nothing without one. Anthropic doesn't audit or endorse this third-party proxy, and the informational example could go out of date. The settings go in LiteLLM's `config.yaml`:

```yaml
model_list:
  - model_name: claude-opus-4-7
    litellm_params:
      model: anthropic/claude-opus-4-7
      api_key: os.environ/ANTHROPIC_API_KEY

litellm_settings:
  drop_params: true

general_settings:
  master_key: os.environ/LITELLM_MASTER_KEY
```